Whenever Ibrahim, a backend developer at a library-software firm, changes his database schema, he wants the change file generated and checked in one go, and only when he asks.

The example custom skill create-migration, in the skills reference of the claude-automation-recommender skill (claude-code-setup plugin for Claude Code), shows how to bundle a script. Its `SKILL.md` reads:

```yaml
---
name: create-migration
description: Create a database migration file
disable-model-invocation: true
allowed-tools: Read, Write, Bash
---

Create a migration for: $ARGUMENTS

1. Generate migration file in `migrations/` with timestamp prefix
2. Include up and down functions
3. Run validation: `bash ~/.claude/skills/create-migration/scripts/validate-migration.sh`
4. Report any issues found
```

The bundled `scripts/validate-migration.sh` contains:

```bash
#!/bin/bash
# Validate migration syntax
npx prisma validate 2>&1 || echo "Validation failed"
```

Because of `disable-model-invocation: true`, only Ibrahim can invoke the skill. The `allowed-tools` line restricts tool access to Read, Write and Bash. The steps tell Claude to write the timestamp-prefixed migration with up and down functions, run the script and report any issues found.